A security engineer named Sofia is reviewing a colleague's Claude Gateway setup and stops at a line that switches off Google Cloud's check on who may call the service. Her organization also limits sharing to its own domain, and she wants to know whether the line is a mistake.

It is the recommended choice in the Claude Gateway Terraform (Cloud Run) example in the anthropics/claude-code repository. The gateway runs its own OIDC sign-in, so the Cloud Run invoker IAM check must be either opened or disabled. The preferred setting, placed in `terraform.tfvars`, disables it:

```hcl
invoker_iam_disabled = true
```

This option creates no `allUsers` binding, and it works under Domain Restricted Sharing, the policy in force at Sofia's organization. The alternative, `allow_unauthenticated = true`, is only the fallback, and organizations with Domain Restricted Sharing reject the `allUsers` grant it makes.